**Q: We use hooks in Claude Code purely as guardrails to block bad actions. Is there more they can do?**

There is, and Anthropic considers it the more valuable use. Hooks are scripts that run at key moments, triggered by events. Anthropic's May 14, 2026 article on large codebases notes that most teams see them as a way to stop Claude from doing something wrong, while their greater value lies in continuous improvement. A stop hook can reflect on what happened during a session and propose updates to CLAUDE.md, the context file read every session, while the context is still fresh. A start hook can load team-specific context dynamically, so every developer gets the right setup for their module without manual configuration.